`fetch_device_logs` is the subject of an open question in the support-desk as-tool plan (2026-10-09) of Anthropic's single-agent-loop-kit. The plan asks the example's diagnostics team whether it can filter by level or return only ERR and WARN lines. If it can, the plan says the `diagnostics` subagent's verdict becomes `fold`, meaning the subagent is folded into the main agent with a better tool. The change that the run actually made, calling `diagnostics` as a tool, would then be a stopgap.